Someone who discovers a security vulnerability while using Claude Desktop, whether or not the app is running in third-party (3P) mode, reports it to Anthropic by filling in a submission form. The form's address is https://hackerone.com/4f1f16ba-10d3-4d09-9ecc-c721aad90f24/embedded_submissions/new. As that address shows, the form is a HackerOne form, and Anthropic manages its security program through HackerOne.